**Q: When does the lesson-plan skill in anthropics/k12-teacher-skills read its output rules, and do those rules control formatting too?**

The `k12-lesson-plan-creation` skill, in Anthropic's GitHub repository anthropics/k12-teacher-skills, keeps these rules in a file called the output contract, `references/output.md`. The skill loads it at Step 5, before making any document, and does so on every path. Each rule in the contract is a hard requirement, but only for the content of the documents. Appearance is handled elsewhere. How the documents look is decided by the path, through that path's rendering file: either `rendering/claude-artifact.md` or `rendering/docx.md`. A rule such as the three-sentence cap on paragraphs therefore applies whichever path produces the documents.